**Q: My long-running Agent SDK app hit `Couldn't read the stored credentials for MCP server`. The credential store is readable again. How do I retry, and is it different in the terminal?**

Retry wherever the message appeared:

* **Agent SDK application that keeps running:** call `reconnectMcpServer()` in TypeScript or `ClaudeSDKClient.reconnect_mcp_server()` in Python. Starting a new session also works.
* **`claude -p` (non-interactive Claude Code):** run the command again.
* **Interactive Claude Code session:** reconnect the server from `/mcp` if it shows as failed there, then ask Claude to try again.

The error leaves your stored MCP sign-ins unchanged, so none of these routes starts with signing in. Do that only if the server then reports that it needs authentication.